To have Claude Code launch a hook's program directly, without going through a shell, an administrator writing hooks in the Enterprise Admin Console supplies two things: the program's full path and a list of arguments. The path goes in `command`, as in `"command": "/opt/corp/bin/license-scan"`. The arguments go in the `args` field, as in `"args": ["--stdin"]`. This is the recommended form for each hook that the console delivers, and such hooks need Claude Code 2.1.336 or later.